**Q: Is there a way to validate a plugin marketplace from Go, and which marketplace ID do I pass in?**

The Anthropic Go SDK has two beta validation methods on `client.Beta.Organization.PluginMarketplaces`, and neither takes a marketplace ID argument. Each accepts only a context and a params value.

`ValidateArchive` takes `anthropic.BetaOrganizationPluginMarketplaceValidateArchiveParams` and calls POST /v1/organizations/plugin_marketplaces/validate_archive. `ValidateRepository` takes `anthropic.BetaOrganizationPluginMarketplaceValidateRepositoryParams` and calls POST /v1/organizations/plugin_marketplaces/validate_repository. The result type is shared: both return `*anthropic.BetaPluginMarketplaceValidationReport` and an error.

```go
archiveReport, err := client.Beta.Organization.PluginMarketplaces.ValidateArchive(ctx, archiveParams)
repoReport, err := client.Beta.Organization.PluginMarketplaces.ValidateRepository(ctx, repoParams)
```